Restrictions for Covered Models appear in only one of the two data handling entries for document-grounded Claude responses on `/v1/messages`. They qualify zero data retention, which is otherwise eligible. The HIPAA entry has no such note and reads Eligible. The feature these entries describe is citations, the Messages API capability that pairs Claude's claims with the supporting passages from documents supplied in the request.